**How are beta features switched on from Python?**

*I'd like to try some of the Claude API functionality that's still in beta. With the Anthropic Python SDK, is there a general pattern, or is each feature different?*

Most beta API features follow one pattern with two parts. First, go through the client's `beta` property, so a message is created with `client.beta.messages.create(...)`. Second, name the feature you want: a beta header value identifies it, and you add that value to the `betas` field of the call.

The `beta` property gives you access, and `betas` enables the particular feature. As one concrete case, context editing is turned on with `betas=["context-management-2025-06-27"]`. For a different beta feature, put its own header value in that list.